**I use Web Search in Claude to patch gaps in old recipes. Now I want the whole story behind a family dish. Is Web Search still the right tool?**

Research is the better fit for that. Web Search helps with jobs like filling in missing ingredients or steps, while Research suits a more thorough deep dive, such as learning the full context around a recipe.

With Research, which you enable from the (+) menu in the chat bar, Claude can draw on culinary databases, historical sources and your own saved recipes across connected tools. It then synthesizes everything into a cited report. Most reports finish in 5 to 15 minutes, and a complex investigation can take up to 45.